With the image for Claude's desktop-control project already built, a DevOps specialist needs to start it so that it receives her API key, sees her local code, and is reachable on the right ports. The project is the Computer-Use Demo in anthropics/claude-quickstarts, and its CLAUDE.md guide gives the full command:

```bash
docker run -e ANTHROPIC_API_KEY=$ANTHROPIC_API_KEY -v $(pwd)/computer_use_demo:/home/computeruse/computer_use_demo/ -v $HOME/.anthropic:/home/computeruse/.anthropic -p 5900:5900 -p 8501:8501 -p 6080:6080 -p 8080:8080 -it computer-use-demo:local
```

The `-e` flag passes `ANTHROPIC_API_KEY` from her shell into the container. The first `-v` mounts her `computer_use_demo` source directory at `/home/computeruse/computer_use_demo/`, and the second mounts `$HOME/.anthropic` at `/home/computeruse/.anthropic`. Four `-p` flags expose ports 5900, 8501, 6080 and 8080. The last argument, `computer-use-demo:local`, names the image that `docker build . -t computer-use-demo:local` produces.